# Which config fields are prompt bytes in the commerce-agents reference code

Anthropic's `anthropics/commerce-agents` repository contains a reference shopping agent and a reference merchant agent. Its commerce-prompt-caching skill, part of the commerce-builder plugin, calls a setting "prompt bytes" when it renders into the static system text or the tool list, the two spans at the front of the cacheable prefix. These are the fields marked `(prompt)` in `commerce_common/config.py` and the role configs, together with `enable_analysis` and `max_items_per_change`, which the merchant tool builder reads. A change to any of them is a redeploy, and the next request misses the cache.

| Config | File | Prompt-byte fields |
|---|---|---|
| `BaseAgentConfig` | `commerce_common/config.py` | `brand_name`, `assistant_name`, `brand_voice`, `enable_web_search`, `close_on_presentation` |
| `ShoppingAgentConfig` | `shopping_agent/config.py` | `domain_rules`, `domain_search_notes`, `enable_disclosures`; system switches `enable_cart`, `enable_orders`, `enable_policies`, `enable_fulfillment` |
| `MerchantAgentConfig` | `merchant_agent/config.py` | `enable_analysis`, `require_host_approval`, `approval_surface`, `stage_shows_preview`; system switches `enable_listing_edits`, `enable_inventory`, `enable_pricing`, `enable_campaigns`; `max_items_per_change`, `max_search_results` |

The last two merchant fields look like plain limits, but they set `maxItems` and `maximum` on tool schemas, which places them in the tool list.

Other parts of a deployment fall on one side or the other:

| Prompt bytes | Not prompt bytes |
|---|---|
| Skills | Guardrail limits |
| Presentation extensions | Memory settings |
| Delegates | Cart caps |
| | Latency knobs: `eager_tool_dispatch`, `rolling_conversation_cache`, `eager_partial_frames` |

The file `tests/test_role_registries.py` asserts this for each of them.